`external_storage` paths in the Admin API create, change and activate External Storage for a Claude Console organization:

```
POST /v1/organizations/external_storage
POST /v1/organizations/external_storage/{external_storage_id}
POST /v1/organizations/external_storage/{external_storage_id}/activate
```

These are sensitive actions, requests that can move data, weaken protections or change access, and by default they need an `org:admin` access token. The same requirement reaches `POST /v1/organizations/workspaces/{workspace_id}/archive` when the workspace being archived has External Storage attached.